The mobile team at a fitness startup launched its coaching feature months ago, yet its area in the Claude Console is still labelled "Test 2" and shares a color with another team's area. Marek keeps clicking the wrong one and is tempted to build a replacement from scratch.

Starting over is unnecessary. That area is a Workspace, a space in a Console organization that separates API resources by use case, and its name and color can both be edited. In the Workspaces list, Marek clicks the ellipsis next to "Test 2" and selects "Edit details." He changes the Workspace Name to "Coaching," picks a different color, and clicks "Save" to apply both changes.

One Workspace is an exception: the default Workspace cannot be renamed and its color cannot be changed.